Before a customer or agent can join a Zoom Cobrowse SDK session, something has to issue a signed JSON Web Token and keep track of who asked for it. The customer support co-browsing guide in the Zoom plugin for Claude (anthropics/knowledge-work-plugins) therefore begins with an authentication server written with Express. A caller sends `role`, `userId`, `userName` and `caseId` in the body of the request. After signing the token, the server finishes with these two lines:

```javascript
logCobrowseSession(caseId, userId, role);
res.json({ token });
```

The route that does this work is `POST /cobrowse-token`.